In most Slack workspaces, a person who isn't a Slack admin can't add Claude to the workspace and needs an admin to do it. The admin goes to claude.com/claude-for-slack, a Slack Marketplace listing, chooses **Add to Slack**, and approves the requested permissions. Companies on Slack Enterprise Grid should expect two Slack actions for this. The result is an installed Claude app, which Claude Tag setup (Team and Enterprise plans) needs before the workspace can be paired.